An engineer at an online grocery store is about to commit a small change to a production service. He has been concentrating for hours and hasn't noticed whether anything is currently broken. If an outage is underway, his change could add to the trouble.

PagerDuty's plugin PagerDuty Pre-Commit Risk Score covers this case. Before committing changes to a production service, he runs:

```
/risk-score
```

The plugin checks whether there are active P1/P2 incidents on that service in PagerDuty. If his changes touch code related to the ongoing incident, it warns him. According to PagerDuty's plugin listing, this helps developers avoid making things worse during an outage. The timing matters: the command is run before the commit, while he can still decide to hold the change back. A PagerDuty API key is required.